# Annotated listing: a terminal assistant with server-side fallback (Python SDK)

This script streams an answer from `claude-opus-5-6` to a terminal. It uses server-side fallback, the beta feature that makes the API retry a refused request on another model within the same call and return a single response.

```python
import anthropic

client = anthropic.Anthropic()

stream = client.beta.messages.create(             # (1)
    model="claude-opus-5-6",
    max_tokens=1024,
    fallbacks="default",                          # (2)
    messages=[{"role": "user", "content": "What is a use-after-free bug?"}],
    betas=["server-side-fallback-2026-07-01"],    # (3)
    stream=True,
)

model = None
for event in stream:
    match event.type:
        case "message_start":
            model = event.message.model
        case "content_block_start":
            block = event.content_block           # (4)
            if block.type == "fallback":
                model = block.to.model
        case "content_block_delta":
            delta = event.delta
            if delta.type == "text_delta":        # (5)
                print(delta.text, end="", flush=True)
        case "message_delta":
            print(f"\n{model} {event.delta.stop_reason}")  # (6)
```

1. The call goes through the beta Messages method, `client.beta.messages.create`, with `model`, `max_tokens` and `messages` alongside `stream=True`.
2. `fallbacks="default"` is the field that asks for fallback on this request.
3. The `betas` list carries the feature's beta header value.
4. Handover detection belongs in the `content_block_start` case. The code reads the block, checks for type `fallback`, and stores `block.to.model`, the model that is taking over.
5. Only `text_delta` deltas are printed. `end=""` avoids extra line breaks and `flush=True` shows each piece immediately.
6. On `message_delta`, the script prints the tracked model next to the stop reason. A stop reason of `refusal` means no model answered, and the printed text should not be kept as an answer.